Some developers building with Claude want the agent loop and tool execution provided for them but still want to operate the process these run in. That combination lies between the Messages API, which gives the most control, and Claude Managed Agents, which offloads the most to Anthropic. The path that offers it is the Claude Agent SDK.